Mei, a platform engineer, is packaging two sets of instructions, one for deploys and one for rollbacks, and wants to know how to arrange the files so the upload for Claude Tag goes through. The archive has to be a Claude Code plugin, a package of skills, and three layouts are accepted.

The first has a `.claude-plugin/plugin.json` manifest at the archive root and each skill in its own folder at `skills/<name>/SKILL.md`:

```text
.claude-plugin/plugin.json
skills/deploy/SKILL.md
skills/rollback/SKILL.md
```

The second is that same layout placed inside a single top-level folder. The third is for a single skill: a `SKILL.md` at the top level whose frontmatter declares the plugin's components. Since Mei has two skills, she uses the first or second layout and uploads the result as a `.zip` or `.plugin` archive of up to 200 MB.